**How Usage Tiers and Rate Limits Work on the Claude API**

Each customer of the Claude API has a usage tier and a set of current rate limits. Developers often assume that a tier is something they select or buy, but on the Claude API the placement happens automatically. Anthropic assigns the tier, and the customer has no step to take in order to be placed in one.

One consequence deserves attention because it runs against a common expectation. Money does not buy a promotion. A customer who makes a deposit or a purchase in the hope of reaching a higher usage tier will not be moved up by it, since the assignment is automatic and no payment changes it.

The place to find out where an account stands is the Claude Console. It shows both the usage tier and the rate limits that currently apply, so a developer who is planning a workload can look up the actual numbers instead of guessing at them.

Automatic assignment does not mean that limits are fixed for good. The Claude Console also accepts requests for higher rate limits, on one condition: the customer must already be using at least 50% of their current limits. Below that level, the request is not yet open to them.

Readers who want a fuller treatment of rate limits and usage tiers will find it in the Claude Platform Docs.